The App Interaction Model is the part of the MCP Apps Working Group's scope that deals with the interaction protocol among three parties: the user, the app, and the host. Bi-directional messaging and app tools are examples of what it includes. MCP Apps is the official Model Context Protocol (MCP) extension for interactive user interfaces, and this area of work sits under its `io.modelcontextprotocol/ui` namespace.